**Which parts of `mcp_server_url` are forgiven**

`mcp_server_url` links a Claude Managed Agents vault credential to an MCP (Model Context Protocol) server, and the match is normalized instead of byte-exact.

| URL part | Treatment before or during comparison |
|---|---|
| Scheme | Lowercased |
| Host | Lowercased |
| Default port | Stripped |
| Trailing slash | Stripped |
| Path | Must be the same |
| Subdomain | Must be the same |
| Non-default port | Must be the same |

A difference in any of the last three rows means that the credential does not match the server.